A computer science student clones a stranger's repository for a class project. Before letting a coding assistant work in it, she wants to know which configuration files in the folder will take effect and whether any of them run commands. Her habit has been to open hidden files one at a time and read them.

Claude Code's folder trust prompt, the question that asks whether to trust a folder, supplies this information. Version 2.1.326 (November 16, 2026) improved the prompt to name the project settings files that Claude Code will load. It does so both at launch and in the `/cd` command.

One difference matters for her second question: the marking of files that run commands was added to the prompt at launch. To see those marks, she should start Claude Code in the cloned folder and read the prompt shown there.